**Connection failed** is what the developer of a birdwatching journal app sees after testing his newly registered AWS KMS key in the Claude Console. He expected a success message and isn't sure whether to move on.

On Claude Platform, clicking **Verify** beside a customer-managed encryption key (CMEK) in the **Encryption keys** list ends in one of two results. **Connected** means the check passed. **Connection failed** means it didn't, and the Troubleshoot CMEK guidance covers the fixes.

One known cause is a key policy without the `kms:EncryptionContext:anthropic:org_uuid` condition, since verification fails when it is missing. The four access-denied errors that each check adds to CloudTrail are expected.

Verification comes before attaching the key to a workspace, a step that can't be undone, so he should fix the cause and get **Connected** first.